Building a proper test of answer quality will have to wait until next month, says the lone maintainer of a gardening-advice widget that runs on the Claude API. She still wants some look at whether a faster configuration gives worse advice.

For a project with no eval, a cheap check is available: take a sample of real inputs, such as questions gardeners actually sent, run both the current setup and the changed one, and read old and new outputs side by side. `/claude-api latency-optimize` suggests this kind of check when an eval can't be built now, and includes it in an unattended run that has a budget but no eval.

The comparison does not replace an eval. Even if the pairs read equally well, the results stay labeled "quality not checked" and are reported as directions, never as wins. `/claude-api build-eval` supplies the eval when she has time.